**Decision guide: which tool shows what a Claude Managed Agents agent did?**

Claude Managed Agents (beta) gives several views of agent behavior. Pick one by the question you are asking.

**"What happened in this one session?"** Open the Claude Console session viewer, which shows what the agent did.

**"Which tool calls did the server deny or pause?"** Look at `evaluated_permission` in the session's events. The field appears on three event types: `agent.tool_use`, `agent.mcp_tool_use`, and `agent.custom_tool_use`. Java and PHP spell it `evaluatedPermission`, and C# and Go spell it `EvaluatedPermission`. For a multiagent session, list the events of each thread as well.

**"Did the agent go beyond what I granted it?"** Consider an offline reviewer. This is an optional job that you run apart from the sessions under review. It reads each session's events once they have been written and flags behavior outside the grant. Claude does the reading, because a long session holds more events than a person can get through. The security review recipe in the Claude Cookbook has a review prompt, setup steps, and working code.

**"Did a session hit its budget or end?"** Subscribe to `session.budget_reached` for the first case and `session.status_terminated` for the second.

**"Why is there no session to look at?"** If a scheduled run failed to start one, the `deployment_run.failed` and `deployment.paused` webhooks are where it shows. A separate webhook, `vault_credential.refresh_failed`, reports MCP OAuth credentials that cannot refresh.